While inspecting traffic from a library catalog assistant, a Java developer notices that every Claude request carries two values in the `anthropic-version` header. The app stamps its chosen API version onto requests in an interceptor, code that modifies a request on its way out, and nobody has edited that code.

The SDK upgrade explains it. The Claude API Java SDK version for API version `2026-10-21` puts the default `anthropic-version` header on the request before interceptors run, whereas in v2 the backend added it afterward. The header is therefore already present, and `putHeader` appends a second value. Switch to `replaceHeaders`:

```java
// Before (v2)
request.toBuilder()
    .putHeader("anthropic-version", version)
    .build();

// After
request.toBuilder()
    .replaceHeaders("anthropic-version", version)
    .build();
```